An engineer who ships a custom Agent Skill to `/v1/skills` should not expect the platform to scan it for malicious content. Claude Enterprise's automated scanning applies to Skills that members upload or edit in claude.ai or Claude Cowork, while uploads through the Skills API, Claude Console uploads included, are left out. For an API deployment, the engineer relies on two measures instead: the enterprise review checklist, whose eight steps are worked through before the Skill is deployed, and version pinning.